ZDR (zero data retention) and HIPAA both show a status of "Not eligible" for Claude Managed Agents, but the details differ. The ZDR status has a carve-out: self-hosted Managed Agents under Legacy ZDR. The HIPAA status applies to all Managed Agents sub-features, with no exception stated. Both statuses describe a product that is in beta on the Claude API and Claude Platform on AWS.